An **email domain** rule is a Claude for Government sign-in rule that places a person in an organization when the domain of their email address matches the rule's domain exactly. The tenant administrator picks that domain from the tenant's verified domains and cannot type an arbitrary one. Group membership is handled elsewhere: placing people in an organization by group calls for a provisioning rule, which matches on directory groups synced over SCIM.